When spending on a Claude Managed Agents session needs a firm stop, the platform can enforce one. It meters three things into the session's list cost: tokens, web searches and session running time. A dollar ceiling on that total is available for every model with a list price, and when a deployment launches sessions, each one receives the same ceiling. This control is the session budget, and its amount is written in cents ("500" is $5).